**The host skill registry in SEP-2640**

The skill registry in the illustrative host sketch of SEP-2640 (Model Context Protocol Skills Extension, created 2026-04-23) is a single internal list that the host application assembles at startup and whenever connections change. It draws on filesystem skill directories and on `skills/list` results from every connected MCP server that declares the `io.modelcontextprotocol/skills` extension. Assembly reads the listing only. The host MUST NOT fetch `SKILL.md` or any supporting file at this stage, since each entry's `frontmatter` already holds everything the registry needs.